**claude-tag-data-viz**

The claude-tag-data-viz plugin is a helper plugin for @claude (Claude Tag) in the repository anthropics/claude-tag-plugins. It composes polished charts from tabular data and offers three output formats: PNG, SVG and self-contained interactive HTML. It uses the `skills/<name>/` layout found across the repository, but its content differs from that of the service plugins, because it ships a Python charting kit instead of curl scripts.